How a service expects to be accessed decides the authentication for a Claude custom connector. If people must sign in individually with their own accounts, choose OAuth. If the MCP server takes a single fixed credential, as an internal tool or a service account might, and it suits you that the whole organization uses it on a Team or Enterprise plan, the fitting feature is request headers, which Claude sends with each request to the server.